A finance analyst is reviewing an engineering budget request and wants a reported figure for how much faster a large company shipped new features after giving its developers an AI model.

Palo Alto Networks reported one in its Claude Platform case study. With Claude on Google Cloud, the cybersecurity company achieved a 20-30% increase in feature development velocity, meaning the pace at which its teams build features. The figure is given as a range and describes this one company's result. The case study lists it beside two other outcomes: new developer onboarding time cut from months to weeks, and 2,500 developers onboarded, ramping up to 3,500 in the coming months. The models in use at the time were Claude 3.5 Haiku for real-time code completion and Claude 3.5 Sonnet for code chat in the editor.